Developers who want AI-generated meeting summaries or AI answers about meeting content in a Windows app built on the Zoom Meeting SDK can find a worked example in Anthropic's knowledge-work-plugins GitHub repository. It belongs to the partner-built Zoom plugin (`partner-built/zoom-plugin`) and sits at `skills/meeting-sdk/windows/examples/ai-companion.md` within it. The example covers two Zoom AI Companion features, Smart Summary and AI Query. Both are reached through helper objects that it calls Level 3 sub-helpers, and the interface that provides those helpers is `IMeetingAICompanionController`.